# Troubleshooting Replay Theater

Replay Theater, a Claude Code mod from the anthropics/claude-code-playground repository, replays the last turn's file edits as one diff per step. Several things that look like faults are documented limits.

**The diff stops at "… N more lines".**
Each step is capped at 12 lines, and that message stands for the remainder. To read the rest of the change, look at the file directly.

**A "⋯" appears in the middle of a diff.**
This mark replaces a skipped run of lines. The mod retains unchanged lines only when they are adjacent to a change.

**A Write step treats every line as changed.**
Check the file's length. For the Write tool, the mod reads the old text from disk right before the write. Once a file exceeds 400 lines, it does no line matching: the old content is shown as entirely removed, followed by the new content as entirely added.

**The replay lists an edit that never took effect.**
Recording happens when the tool is called, not when the edit succeeds. An edit that you went on to deny remains in the replay, as does one that failed.

**The Replay hint doesn't appear above the prompt after a turn with edits.**
See whether another mod draws in the same place. That strip, known as the band, is shared between mods, and only one of them shows if two draw there. The hint is not the only way in, because the mod also registers a slash command that opens the replay:

```text
/replay
```